A solar installer's quoting tool has a config file full of model names, collected while it ran on Microsoft Foundry (hosted on Anthropic). Management now proposes Microsoft Foundry (hosted on Azure). The tool depends on Claude reasoning at length over odd roof layouts and answering simple price lookups quickly.

This is adaptive thinking: Claude determines for each request whether to think and how much. Ten models support it through the Messages API on the Anthropic-hosted option but aren't listed for the Azure-hosted one:

* Claude Fable 5.2, Claude Fable 5.1, and Claude Fable 5
* Claude Mythos 5.2, Claude Mythos 5.1, and Claude Mythos 5
* Claude Opus 5.6, Claude Opus 4.7, and Claude Opus 4.6
* Claude Sonnet 4.6

The developer checks the config against those names. Each match means staying Anthropic-hosted or switching to an Azure-listed model, such as Claude Opus 5.5 or Claude Sonnet 5.6.